Redeeming a `fallback_credit_token` requires the retry to mirror the request that was refused. Three things have to be repeated exactly: the prompt, the tools, and the thinking blocks. The token belongs to fallback credit, a Claude Messages API beta enabled with `fallback-credit-2026-07-01` on both calls, and it bills a retry on another model as though the conversation had started there. A token that fails produces a 400 error by default, so build the retry from the same data that produced the first request.